Giving up Claude's earlier reasoning is the price of safely changing a system prompt or tool list in a message thread, the beta in which the Claude Messages API briefly stores a conversation. Such a change means a new create request with the full conversation. On Claude Opus 5.6, Claude Opus 5.5, Claude Sonnet 5.6, Claude Sonnet 5.5, Claude Haiku 5.5, Claude Fable 5.2, Claude Fable 5.1, Claude Mythos 5.2 and Claude Mythos 5.1, that request can fail with a 400 while old reasoning remains in it. Removing each `thinking` block and each `redacted_thinking` block beforehand prevents this, and the reply is then produced without them.